A cardiologist holds shares in the company running her trial and is also paid by it for unrelated consulting. She wants to know which of these she has to declare. The clinical-trial-protocol skill in Anthropic's life-sciences repository, in its policy based on 21 CFR Part 54, lists four disclosable financial interests for clinical investigators:

1. Compensation where any payment is tied to study outcome
2. A proprietary interest in the product (patent, trademark, copyright, licensing)
3. Equity interest in the sponsor exceeding $50,000
4. Significant payments of other sorts exceeding $25,000 annually for services not directly related to the study

By this list, her shares are disclosable if they exceed $50,000, and her consulting fees are disclosable if they exceed $25,000 a year. The skill gives no dollar threshold for the first two items.